**When the story of a quarter is spread across many tools**

A quarter's evidence rarely sits in one place: updates are in Slack, a finance report is on Google Drive, and churn details are in an email thread. Someone who needs a presentation that connects these pieces can hand the job to Claude Cowork. It follows leads from one tool to the next, brings out what only appears when the pieces are read together, and organizes the slides around that central thread. Claude Academy estimates roughly 15 minutes for this workflow.